**Q: I assume anthropics/commerce-agents includes an eval harness I can point at my shopping agent. Where is it?**

There isn't one. The anthropics/commerce-agents repo ships no eval harness, and the commerce-evals skill in its commerce-builder plugin gives the reason: a case only means something against your own catalog, orders, and fixtures, so the suite is yours to build.

The repo does provide a tool for a different job. Gate behavior that needs no model (provenance, caps, guardrails, approval) is unit-tested with `FakeClient` in `commerce_common/testing.py`, where `commerce_common/` means `commerce-common/commerce_common/` in the reference repo. Evals cover what the model decides.